**After a 429 from Claude in Microsoft Foundry, which header tells me when my token quota resets?**

None of Anthropic's standard token rate limit headers is available for that. Foundry signals an exceeded rate limit with `429 Too Many Requests`, but its responses leave out `anthropic-ratelimit-tokens-reset`, `anthropic-ratelimit-input-tokens-reset` and `anthropic-ratelimit-output-tokens-reset`. The matching `-limit` and `-remaining` headers of those three families are missing as well, which makes nine headers in total. Manage rate limiting through Azure's monitoring tools instead; Azure Monitor, for example, tracks API usage, latency and error rates. In the application itself, respond to the 429 status with retries that use exponential backoff.